**Q: HTTP client, supports both stateless and legacy MCP. How do I detect an old-only server?**

Try a new-version request and fall back on the error. Under SEP-2575, "Make MCP Stateless" (a Model Context Protocol proposal created 2025-06-18, status Final), an HTTP client that supports both versions may attempt any request in the new version, for example `tools/list` with the `MCP-Protocol-Version` header. A server that supports only the earlier version returns `400 Bad Request` (or `Unsupported protocol version`). Your client then falls back to the earlier version and performs initialization for future requests. This approach is specific to HTTP. On STDIO a client cannot rely on a per-request error and SHOULD probe with `server/discover` first.